A procurement manager at a logistics company is about to renew a contract with a software supplier. Her company already pays for Bitsight, and she wants to check how risky that supplier looks, but she would rather type a question than dig through screens.

The Bitsight plugin listed in the Claude marketplace is meant for this kind of question. It lets users ask about security ratings, vendor risk, findings, alerts, and threat intelligence in plain language. She could write, for example, "What is this supplier's security rating, and are there any alerts about it?"

The plugin works from her existing Bitsight access, so what she asks about is the Bitsight data she can already reach. To start, she uses the "Add to Claude" link on the Bitsight page in the Claude marketplace.